**Pre-launch checklist: limits for a product that uses Claude Managed Agents, fast mode, and Message Batches**

Each of these Claude Platform features has limits separate from the standard Messages API rate limits. Confirm every item for your organization.

**Claude Managed Agents**

- [ ] Calls to create endpoints, such as those for agents, sessions, and environments, stay within 300 requests per minute. An even pace at that limit is 5 requests per second.
- [ ] Calls to read endpoints, such as retrieve, list, and stream, stay within 1,200 requests per minute.
- [ ] Totals include every service in the organization, because both limits apply per organization.

**Fast mode (`speed: "fast"`)**

- [ ] You know whether an access request is needed. Certain models carry a default fast mode rate limit on qualifying usage tiers, and those need no request.
- [ ] Anyone planning to use fast mode with Claude Opus 5 knows that it is in research preview for that model.
- [ ] The workload isn't on Claude Platform on AWS, where fast mode is unavailable.
- [ ] You have looked up the limits in the Claude Console on the Rate limits page, `platform.claude.com/spending/rate-limits`.
- [ ] Monitoring captures the `anthropic-fast-*` response headers, which track usage against those limits.

**Message Batches API**

- [ ] If you need more than the Scale tier offers, you have contacted sales about the Custom tier through the same Rate limits page.
- [ ] On Claude Platform on AWS or Claude Models on Google Cloud (Anthropic managed), you have checked that page for **Request higher limits** and used it if it was shown.